Something odd shows up in Lars's log. He records each time his completion check runs in Claude Code, and some entries belong to tasks that no agent ever explicitly ticked off. He suspects a bug in his script.

The script is working as intended, because the `TaskCompleted` hook fires in two situations. The first is when any agent explicitly marks a task as completed through the `TaskUpdate` tool. The second is when a teammate in an agent team finishes its turn with in-progress tasks. Lars runs an agent team on his mobile app, and his extra entries come from that second case.

His handler therefore has to suit both triggers. One output differs between them: `{"continue": false, "stopReason": "..."}` lets a teammate go idle at the end of its turn, while Claude Code ignores `continue: false` on a `TaskUpdate` call.